**`POST /v1/organizations/plugins` and initial visibility**

This Claude Enterprise Plugins API endpoint uploads a new plugin:

```
POST /v1/organizations/plugins
```

The created plugin has no installation settings of its own. Installation settings decide who can use an organization-owned plugin, so the new one inherits the default of its marketplace, the container that holds it. Unless someone has set a default there, the inherited value is `not_available`, which hides the plugin from members.